The EFS card's wording is worth checking before any terms are accepted. In the Verification Portal, the **Enterprise Frontier Safeguards** card under **Programs** should mention customers when a company plans to offer Enterprise Frontier Safeguards (EFS) on Claude Platform. A card that doesn't means the admin selects **Customer use** at the portal's prompt, ahead of acceptance, knowing the company can't switch back by itself. When the portal never offers that option, the admin stops and asks the Anthropic account team.